**Four checks before replaying a Claude Opus 5.5 request as a keep-alive**

A keep-alive request re-sends the previous Claude Messages API request with `max_tokens` at 0, so that the 5-minute prompt cache survives a pause.

**1. Does the traffic justify it?** On Claude Opus 5.5 and Claude Sonnet 5.5, where a cache read costs 0.05x the input price, keep-alive beats the 1-hour duration when just 1 or 2 gaps in 20 fall between 5 minutes and an hour and none exceeds about half an hour. At default effort, Anthropic measured 8% to 13% lower cost on Opus 5.5 and 8% to 16% on Sonnet 5.5, using requests sent with `max_tokens: 1`.

**2. Will the API accept it?** With `max_tokens: 0`, a request is rejected if it uses structured outputs, forces a tool choice, or sets `thinking.type: "enabled"`. Put those workloads on the 1-hour duration. The top-level `compaction` parameter also causes rejection, which rules out replaying a compaction-on-demand request.

**3. Is the body minimally edited?** Set `max_tokens` to 0 and delete `stream`, because such a request cannot stream. The prefix stays identical byte for byte.

**4. Do the headers match the original?** Omitting the original `anthropic-beta` header gets the body's beta-gated fields rejected. In this cURL command, `$ORIGINAL_BETA` holds that header's value; drop the line if the original request had none.

```bash
jq '.max_tokens = 0 | del(.stream)' last_request.json | \
  curl https://api.anthropic.com/v1/messages \
    -H "x-api-key: $ANTHROPIC_API_KEY" \
    -H "anthropic-version: 2026-10-21" \
    -H "anthropic-beta: $ORIGINAL_BETA" \
    -H "content-type: application/json" \
    --data-binary @-
```

Here `last_request.json` is the saved body of the previous request.